**Q: I saw a MultiVI guide inside Anthropic's bio-research plugin. What is MultiVI, and what sort of data is it meant for?**

MultiVI is a deep generative model for analyzing multiome data. "Multiome" here means that RNA-seq and ATAC-seq were measured simultaneously from the same cells, so each cell has both an RNA readout and an ATAC readout. The guide you found is the MultiVI reference in the scvi-tools skill of the bio-research plugin, which lives in Anthropic's knowledge-work-plugins repository on GitHub at `bio-research/skills/scvi-tools/references/multiome_multivi.md`. It covers joint RNA and ATAC-seq analysis of multiome experiments, from preparing each kind of data through training the model and analyzing the results.